**Q: I assumed a lone agent has to finish its web research before it can query our database. Doesn't a single agent always work one tool at a time?**

No. The illustrative single-agent research example in Anthropic's guide to building effective AI agents has one agent running two tools at once. In that hypothetical, Claude reasons that the external research on productivity tools doesn't initially depend on the company's internal data, so it splits the work into parallel searches and plans to correlate the findings at the end. It then uses its native parallel tool calling to run a web search tool and a SQL database tool concurrently, both connected through the Model Context Protocol (MCP). According to the guide, running them concurrently reduces total response time significantly.